**More than 90 countries, 450+ surveys**

More than 90 countries and 450+ nationally representative household surveys make up the body of work covered by one survey program on population, health, and nutrition. Those figures come from a Claude marketplace listing for an MCP (Model Context Protocol) integration that connects AI tools to the program's public aggregate data. The program in question is The Demographic and Health Surveys (DHS) Program, and the listing carrying these numbers is titled Demographic and Health Surveys.